Developers who weren't told whether their Claude Code gateway credential is a bearer token or an API key start with `ANTHROPIC_AUTH_TOKEN`, and the direct test request to the LLM gateway can reveal a wrong guess. When the gateway refuses the credential, the request comes back with status `401`. The remedy for a guessed variable is to move the credential to the alternative, `ANTHROPIC_API_KEY` or the reverse, and re-export it.